**Givebutter app for Claude: what it does**

The Givebutter app, listed in the Claude marketplace under the tagline "Manage your fundraising," connects a Givebutter account to Claude. Once connected, a nonprofit team can work with its fundraising data conversationally, asking questions in plain language. The listing describes this as working with "no exports, no dashboards, no switching tabs." Givebutter is a fundraising and donor management platform for nonprofits, and the company builds and maintains the app itself.